**First time adding an app in OneLogin. What do I search for to set up Claude?**

Search for "SAML Custom Connector" and build the Claude application from it. The steps in the OneLogin Admin portal are:

1. Go to Applications → Applications → Add App.
2. Type "SAML Custom Connector" in the search and choose "SAML Custom Connector (Advanced)".
3. Give the app the name "Claude" and click "Save".

This application is where you then configure SAML, the sign-in protocol behind single sign-on (SSO) between OneLogin and Claude. The procedure needs OneLogin Super User access and applies to Claude Team plans, Enterprise plans, and Console organizations with a parent organization.